**Our payouts don't line up with what's in our accounting, and sorting it out means looking in several systems. Does Windsor.ai for Finance include anything for longer investigations like that?**

It includes finance-analyst, described as a finance analyst for Windsor.ai. It is meant for multi-step work across Stripe, QuickBooks, PayPal, Xero, Chargebee and Braintree. Reconciling payouts with accounting is one of the examples given for it, which matches your case, and explaining a change in revenue is another. Windsor.ai for Finance is the Claude plugin made by Windsor.ai, and finance-analyst sits in it alongside five skills and three report commands, `/mrr-report`, `/overdue-invoices` and `/revenue-report`.